Manual extended thinking is the mode found on Claude Haiku 4.5. A request turns it on with `thinking.type: "enabled"` and supplies `budget_tokens`, and the model does not support the effort parameter. Claude Haiku 5.5 works another way: it uses adaptive thinking, in which the model decides how much to think and effort steers that decision. On the Claude API, effort for Claude Haiku 5.5 defaults to `medium`.